Validation, in the sense Claude Academy's Claude 101 course gives it for AI data analysis, means confirming that an AI approach reproduces results you already know. It builds confidence, but it does not remove your responsibility. Once you apply the validated approach to new data, three duties remain: check that the numbers make sense, take accountability for the final report, and be transparent about the role AI played in the analysis.